A legal-drafting startup's engineer registered the company's Microsoft tenant with Anthropic, then handed the Python SDK the token file found inside an Azure Kubernetes Service (AKS) pod. The Claude API rejects it. The Entra-mediated Workload Identity Federation (WIF) path on AKS takes two hops, and the first one was skipped. Hop one sends the projected Kubernetes token from `AZURE_FEDERATED_TOKEN_FILE` to `https://login.microsoftonline.com/<TENANT_ID>/oauth2/v2.0/token` with the federated `client_credentials` grant and receives a Microsoft Entra access token. Hop two gives that Entra token to the SDK as the identity token, through `identity_token_provider` in Python. The Anthropic federation rule evaluates the Entra-issued token, not the projected file, so its claims should come from the former. A workload already using the Azure Identity library can obtain the Entra token from `DefaultAzureCredential` with the scope `api://<APP_ID>/.default`.